**Q: I've used the Python MCP SDK for a while and I'm moving to Rust. Will the code look the same, so I can translate it line by line?**

Don't count on a line-by-line match. Each official Model Context Protocol (MCP) SDK follows the idioms and best practices of its own programming language, so the Rust SDK is shaped by Rust conventions and the Python SDK by Python conventions. The core capabilities do carry over: both let you create MCP servers that expose tools, resources, and prompts, build MCP clients, and use local and remote transports. For installation instructions and examples in Rust, start at rust.sdk.modelcontextprotocol.io, and confirm there which protocol revisions the Rust SDK supports.